Requests reach the proxy of an MCP tunnel, the component that routes them to your MCP servers, on `localhost:8080`. The container that delivers them there also opened the connection from your network out to Cloudflare's edge servers, and it moves encrypted traffic between those servers and the proxy. In MCP tunnels on Claude Platform (research preview), that container is cloudflared, the open-source connector from Cloudflare. Other names for it are the outbound connector and the tunnel connector, and it has no relation to Managed Agents.